An antiques marketplace offers an appraisal lookup that closes at 6 p.m., while dealer conversations continue past that hour. Earlier calls to the lookup used async tools on the Messages API, meaning a `tool_result` with `status: "running"` followed by a later result. The app's model lacks mid-conversation tool changes (a beta feature), so a `tool_removal` block can't withdraw the tool.

Dropping the definition isn't possible either, because any later request of the conversation without it returns a 400 error. The application leaves the definition in `tools` and refuses each new call with a `failed` result:

```json
{
  "type": "tool_result",
  "tool_use_id": "toolu_07",
  "content": "The appraisal tool is no longer available.",
  "status": "failed"
}
```

The `content` of a `failed` result must be text and can't be empty. The block also can't carry `is_error` alongside `status`, even `is_error: false`.